**Key validation as a webhook catch-up step**

Validation is how you catch up on missed encryption key events from organization webhooks (Claude API, beta). Those events report that your key management service keeps refusing a customer-managed encryption key, or that the key works again. List your organization's keys, then validate each one. For a key about which you received no event, a `success` result ends the check, unless Messages API requests are failing.